Greater detail about capabilities and wider coverage of situations can go into the same Agent Skill description. A data skill can state that it computes summary statistics, adds derived columns, generates charts and cleans messy data, while also telling the agent to use it for CSV, TSV or Excel files "even if they don't explicitly mention" keywords such as "CSV" or "analysis." Those two changes separate the "after" version of the Agent Skills CSV example from its "before" version, which said only "Process CSV files."